`ToolSearch` is the first tool that the build-connector skill in Anthropic's Small Business plugin has Claude call when checking whether it can already reach a product. The query is the exact product name:

```
ToolSearch({query: "ServiceTrade", max_results: 5})
```

When that call returns nothing relevant, the skill's discovery file allows one retry. The second query uses the vendor's category in place of the brand name, for example `"field service management"`.